**Q: Claude asked me for a brand's "numeric Facebook page ID" so QuickDesign can add it. Where on earth do I find that?**

You can copy it from Meta Ad Library. The QuickDesign skill estimates that this takes a user about 15 seconds and calls it the most reliable fallback when a page URL can't be resolved:

1. Open https://www.facebook.com/ads/library/
2. Search for the brand in the brand search field.
3. Click the brand to open its ad library page.
4. Copy the value of `view_all_page_id=` from the URL. For `?...&view_all_page_id=155577444523958`, the value is `155577444523958`.
5. Paste the number back to Claude.

Claude then runs `quickdesign spy add <numeric-id>` with the number you pasted, which registers the brand in Spy Brands, QuickDesign's competitor ad library.